**Deciding Whether Forest Canopy Suits a Project**

Forest Canopy is one of the themes in theme-factory, a skill in Anthropic's `anthropics/skills` GitHub repository. A skill, in that repository's terms, is a folder of instructions, scripts and resources that Claude loads dynamically for specialized tasks. The questions below help match a piece of work to this theme.

*Is the subject on the theme's own list?* The theme file, `skills/theme-factory/themes/forest-canopy.md`, names five kinds of material under its "Best Used For" heading: environmental presentations, sustainability reports, outdoor brands, wellness content and organic products. A slide deck on an environmental topic or a report on sustainability falls directly within that list, as does material for an outdoor brand, a wellness piece or an organic product.

*Does the intended mood match?* The file calls Forest Canopy natural and grounded, built on earth tones and inspired by dense forest environments. Work that should feel earthy and forest-like lines up with that description.

*Are the fonts acceptable?* Choosing this theme means headers in FreeSerif Bold and running text in FreeSans. If a project already requires other typefaces, that requirement differs from what the theme specifies.

When the subject appears among the five listed uses, the earth-toned forest character fits, and the FreeSerif Bold and FreeSans pairing works, Forest Canopy matches the project on every point its file describes.